Zero data retention (ZDR) on Amazon Bedrock, Claude Models on Google Cloud (Google managed), and Microsoft Foundry can cover the whole account, project, or subscription. It can turn on at any time after you accept the Platform Zero Data Retention terms. If customers of yours who aren't eligible already use the covered Claude models there, move their traffic before accepting, or right away if you have accepted. When Anthropic has given a later date for a specific model, that model's traffic can be moved by that date instead.